Before upgrading self-hosted Claude Managed Agents from any release, check how each database connection string carries its password, because a violation keeps the server from starting. A password followed by more keys in a `key=value` string needs single quotes, with a backslash before each quote or backslash it contains. That applies to both `password` and `sslpassword`. For the password `a\b`:

```text
password='a\\b' host=db.example.com
```

Embedding `password=` within some other value is disallowed. The permitted locations are a URL after the username, the `password` key, and `PGPASSWORD`.